Estimating the work to reach `claude-fable-5-2` starts with the Opus version that a Messages API project calls today. Each step back in version can add a batch of changes without removing the newer batches. A team on Claude Opus 4.8 skips the extra batches entirely. One on Claude Opus 4.5 handles the 4.5, 4.6 and 4.7 batches. One on Claude Opus 4.1 or older handles those three plus the 4.1 batch. These are the four cumulative "or earlier" groups of extra steps for Claude Fable 5.2, and the rule is to apply every group that includes your model.